Who and what must be ready when a Claude Enterprise MCP tunnel moves to another certificate authority (CA)? The person is someone with the Owner or Primary Owner role, who reaches the tunnel in claude.ai through **Organization settings > Tunnels**. The tooling is OpenSSL 3 in a terminal with access to every install, plus the recorded chart version and digest (or a recovered digest) if you run `helm upgrade`. Since a tunnel holds two CAs at most, space for one more completes the prerequisites that all the replacement procedures share.